**`autoMode` in Claude Code managed settings**

Claude Code's `autoMode` settings, which hold rules for the Auto mode safety classifier, can be deployed in Claude Code managed settings on each device that runs Claude Desktop on 3P. Use them for a `claude` command that runs in a terminal or in a session's shell, since that command doesn't get Claude Desktop's `autoModeRules` key. A session that receives both combines the lists.